**Q: I pushed a fix for everything Code Review complained about, and the Claude Approvals check is still stuck. No new review has kicked off either. What now?**

A failed Code Review from an earlier commit can go on holding the **Claude Approvals** check even after you push a fix. Since no new review started, request one by posting a new comment on the pull request with only this text:

```
@claude review
```

Make it a new comment and leave out any other words. The command takes write access to the repository, so if you lack that, ask someone who has it to post the comment.